**Why must I store old checkpoints? Isn't a valid signature on the latest one enough?**

A signature and a saved checkpoint do separate jobs in the Access Transparency transparency log (beta, Claude Compliance API). A checkpoint is a signed statement committing to the log's contents. When its signature comes from a key among Anthropic's published key fingerprints, you know the checkpoint originated from Anthropic's log.

Defense against a rewritten history depends on what you retained. A consistency proof running from the checkpoint you saved last time to the new one demonstrates that the history you had already observed was only extended. Keep the last checkpoint you verified in durable storage so that each run has an earlier state to compare against.